# `service_created` and `service_deleted` (Claude Compliance API)

`service_created` and `service_deleted` are activity types that `GET /v1/compliance/activities` returns in Anthropic's Compliance API. The first is logged when an org service (an organization's named service) is explicitly created, and the second is logged when an org service is deleted. Both carry a required `service_name` string with the org service name. An excerpt with other fields omitted:

```json
{
  "type": "service_created",
  "service_name": "external:my-service"
}
```